**Letting each person sign in to an MCP server**

A support team lead asks IT to connect the ticketing system's MCP server to Claude Desktop 3P. Until now the team has passed one shared token around in chat. The server supports OAuth, so Lin, the administrator, can have people sign in individually.

She opens the Enterprise Admin Console, the Anthropic-hosted console that manages Claude Desktop 3P configuration, and goes to **Organization settings > Desktop 3P**. On the **Connectors** page, she sets **OAuth** for the server to one of two options:

- **Auto-register (dynamic client registration)**
- **Bring your own client**

With either choice, each user signs in through the browser. Lin still checks whether the server also needs a client secret. A confidential OAuth client secret is supplied by a script on each device, whose path goes in the **Client secret helper script** field.